**Q: If I ask the TRES plugin for a ledger export and forget the dates, I assume Claude picks a sensible period and runs it?**

No. The `tres-report-create` skill in the TRES Finance plugin for Claude Code makes clarifying scope mandatory before any export is triggered, and it tells Claude to ask when a required date range is missing.

The report type is also required. Currency has a default, `"usd"`, which applies unless you say otherwise. An analysis goal is needed only if you want the data analyzed rather than just the file, and it defaults to a general summary of totals, top items and trends. The skill's sample confirmation reads: "I'll generate a Transaction Ledger for Q1 2025 as CSV. Starting now."